To let a travel-expense agent convert currencies, a developer pasted the exchange-rate provider's key straight into the system prompt. The provider offers an ordinary REST API and no MCP (Model Context Protocol) server, so MCP authentication seemed irrelevant.

Claude Managed Agents (beta) handles this with Vaults, its credential store. A credential of type `environment_variable` is meant for an API or CLI that is not an MCP server but still needs a secret. The secret is substituted at egress, the point where the request goes out, so the key can be deleted from the prompt.

This approach does not fit every setup, and self-hosted sandboxes, where tools execute in your own infrastructure, are one such case. There, give the agent a custom tool for the exchange-rate lookup and keep the secret on the host side.